# Decision guide: combining CMEK with zero data retention

Whether customer-managed encryption keys (CMEK) can be paired with zero data retention (ZDR) depends on the product and on the kind of ZDR. Find your situation below.

| Situation | Can you use CMEK? |
|---|---|
| Claude Enterprise organization with Claude Code ZDR | Yes, the two can be used together |
| Claude Platform workspace on legacy zero data retention (Legacy ZDR) | No, they can't share a workspace |
| Claude Platform workspace with Standard data retention (30 days) | Yes |
| Claude Platform workspace that uses Enterprise Frontier Safeguards (EFS, beta) | Yes |

**If you are on Claude Enterprise,** your organization doesn't have to choose between CMEK and Claude Code ZDR.

**If you are on Claude Platform and want both a key and ZDR in one workspace,** look at EFS. It is ZDR, and it writes the workspace's Sealed Safety Data to storage that you own. Anthropic encrypts that data under your key first and then writes it to your bucket. EFS is in beta.

**If your Claude Platform organization is on Legacy ZDR and only part of its traffic should use a key,** switch one workspace to Standard data retention and attach the key there. The rest of your workspaces stay on Legacy ZDR.

Standard data retention and EFS are the only two workspace configurations on Claude Platform to which a key can be attached.